`https://zoom.us/oauth/authorize` and `https://zoom.us/oauth/token` are the two OAuth endpoints for a user-type Zoom Team Chat integration, the kind that uses the Team Chat API and posts as the user. The first URL is for authorization, and the second is for the token exchange. The Team Chat get-started guide in the Zoom plugin, part of Anthropic's knowledge-work-plugins repository, lists them under the instruction "Use OAuth endpoints correctly."

```
authorize:      https://zoom.us/oauth/authorize
token exchange: https://zoom.us/oauth/token
```